The container image for a moving company's quote assistant crashes on boot. The build copies only application code, and that code expects to read IDs from a JSON file left behind by the setup tool.

That file is `claude-lock.json`, where `ant apply` records IDs for Claude Managed Agents resources. It belongs beside the definition files, and the running app should not depend on it. The developer copies the needed IDs once into the app's own config or environment variables: the agent ID, the environment ID and, for a scheduled agent, the deployment ID.

Lockfile entries are keyed by the path that the `ant apply` plan printed, so the agent's ID is at `resources["./agents/quote-assistant.md"].id`. The Python app then reads its own settings:

```python
import os

AGENT_ID = os.getenv("AGENT_ID")
ENV_ID = os.getenv("ENV_ID")
```